**Our Zoom Virtual Agent campaign is fully configured but never appears in our Android app's WebView. A colleague thinks the campaign's targeting might be leaving out mobile. Is that plausible?**

Your colleague is pointing at the right thing. For a campaign that is configured but not showing, the Virtual Agent troubleshooting guide in the Zoom plugin for Claude (part of Anthropic's knowledge-work-plugins repository) lists two checks. The first is to confirm that campaign targeting includes mobile when the page is displayed in an Android or iOS WebView, which is your situation. The second is to validate the network responses from the style/config API. Look at the targeting, and if mobile is already included, inspect those style/config responses next.